Revalidata Contracts is delivered as a remote MCP server, where MCP stands for Model Context Protocol, and users sign in to it with OAuth. Its Claude marketplace listing puts this in one line: "Remote MCP server with OAuth sign-in." Through that server an AI agent gets a contract reader that lists the deadlines and critical dates it finds in documents such as leases and mortgages.